A middle school math coach collects short quizzes from several teachers and wants the basic facts about each one to appear in the same order every time. Checks built with `k12-check-for-understanding`, a skill in Anthropic's k12-teacher-skills GitHub repository, have a fixed layout for those facts. The skill builds a formative check of 1–3 items for a math standard, and its math reference file, `references/math.md`, tells Claude to give the check's meta block, a set of labeled rows describing the check, six rows in this order:

1. `Standard`
2. `Grade`
3. `Rigor`
4. `Learning goal`
5. `Prerequisite standards`
6. `Leads to`

The math file says what each row contains. The templates for the meta block are kept in a separate file, `references/output.md`, so the coach would open that one to see the format.